`/add-registry` is a command that contributors to the GitHub repository anthropics/claude-cookbooks can run to add a cookbook's entry to `registry.yaml`. It takes the path of the notebook as its argument:

```
/add-registry <notebook-path>
```

Running the command is one of two accepted routes, since the entry may also be added manually. The repository's pull request template mentions both in the last item of its Cookbook Checklist, which applies to new cookbooks and to significant updates of existing ones.